A plant manager facing a customer deadline tells Claude to "fill it in completely", meaning the 8D, the corrective action report with sections D1 to D8. The evidence is thin and two causes are tied.

The root-cause-capa skill in Anthropic's Claude for Manufacturing plugin still produces the 8D, provided the NCR (nonconformance record) has a cited requirement and is approved. Thin evidence, an unresolved tie and a request like his do not block it. D1 to D5 and D7 are populated from the evidence, and D4 keeps its ranking of candidate causes and its uncertainty.

D6 and D8 stay as empty structured placeholders, despite the request. They need a real-world outcome and a human signature, and a pre-filled D6 would be a false record of verification.